**`baseUrl` on `BedrockBackend` (Anthropic Java SDK)**

`BedrockBackend`, the Amazon Bedrock backend of the Anthropic Java SDK, gained a configurable base URL in version 3.13.0 (2026-11-23). The URL can be set on the builder:

```java
BedrockBackend.builder().baseUrl(...)
```

The alternative is the `ANTHROPIC_BEDROCK_BASE_URL` environment variable, used together with `fromEnv()`. Either setting sends requests to another address, such as a VPC interface endpoint. Signing did not change: requests are still signed for the configured region. Earlier versions always sent requests to `https://bedrock-runtime.<region>.amazonaws.com`.